A fresh retention period after pausing an agent isn't automatic on Kubernetes deployments of self-hosted Claude Managed Agents. The pause first has to be recorded by the dispatcher, whose checks run 5 minutes apart. No pause is recorded unless the retention value is above `0` at the time. Only a recorded pause restarts the day count from zero, and the count in question belongs to `dispatcher.retentionDays`.